# Decision guide: an inherited schema has unsupported constraints, and the client is in Rust

Structured outputs make Claude's reply follow a JSON schema, but the Claude API doesn't support every JSON Schema constraint; `minimum` is one that it lacks. Unsupported features return a 400 error. A Rust developer holding such a schema has two routes.

| Situation | Route |
|---|---|
| The constraint can simply be dropped | Delete it and send the cleaned schema |
| The constraint should still be stated to Claude | Pass the schema through `anthropic::json_schema::transform()` before sending; it relocates unsupported constraints into field descriptions |

On either route, set `additionalProperties` to `false` on every object and remove keywords that aren't JSON Schema, such as OpenAPI's `nullable`.

**What stays the same afterward.** The Rust SDK accepts the schema as a `serde_json` value. `JsonOutputFormat::new` builds the format from it, and `OutputConfig::new().format(format)` packages it for the builder. Here is the first route, for `claude-opus-5-6`:

```rust
let format = JsonOutputFormat::new(json!({
    "type": "object",
    "properties": {
        "venue": { "type": "string" },
        "catered": { "type": "boolean" },
    },
    "required": ["venue", "catered"],
    "additionalProperties": false,
}));

let params = MessageCreateParams::builder()
    .model(Model::ClaudeOpus5_6)
    .max_tokens(1024)
    .messages([MessageParam::user("Extract the booking: lunch provided at Harbor Hall.")])
    .output_config(OutputConfig::new().format(format))
    .build();
let response = client.messages().create(params).await?;

let booking: Value = response.parse_output()?;
println!("{booking:#}");
```

**How to read the reply.** Choose `parse_output()`. With the `Value` annotation it yields a `serde_json::Value`, and the `:#` flag prints it with indentation. Developers arriving from other SDKs can drop a habit here: PHP code hunts for the text block and calls `json_decode()`, and Ruby code does likewise with `JSON.parse`, while Rust code asks the response directly.